Session tool runner is the name of the Anthropic Go SDK component that takes over custom tool execution for a Claude Managed Agents session. Created with `client.Beta.Sessions.Events.NewToolRunner`, it runs each custom tool call that is allowed, sends the result to the session, and reconnects. Pair it only with the latest release of the SDK, since older runners can execute a call even though it was denied.

```bash
go get github.com/anthropics/anthropic-sdk-go/v2
```